`HttpRequest` in the Claude API Java SDK requires a base URL as of the release that uses API version `2026-10-21`. Leaving it out makes `build()` throw an `IllegalStateException`, where v2 returned a request whose `baseUrl()` was `null`. The rule matters for requests you construct yourself, such as in a test of an interceptor. Requests built by the SDK already had a base URL.

```java
// v2: returns a request with a null baseUrl()
// Release for 2026-10-21: throws IllegalStateException
HttpRequest request = HttpRequest.builder()
    .method(HttpMethod.GET)
    .build();
```